**"Privacy choices" on anthropic.com**

"Terms and policies > Privacy choices" is a link path in the footer of anthropic.com, Anthropic's main website. Clicking it lets a visitor control how and when their personal data is shared or used. It is one of three methods Anthropic offers; the others are the privacy choices item in the claude.ai overflow menu and global privacy controls in the browser. Necessary cookies cannot be refused.